# Design note: showing user-side events in a Managed Agents session viewer

**Context.** The viewer renders a Managed Agents session (beta, Claude API) from the events returned by `GET /v1/sessions/{session_id}/events`. This note covers the pane for user-side events.

**Scope.** Six types carry the `user.` prefix: `user.message`, `user.interrupt`, `user.tool_confirmation`, `user.custom_tool_result`, `user.tool_result` and `user.define_outcome`. The `system.message` type has its own prefix, so a prefix match on `user.` will skip it, and the pane must add it by name to show it. The decisions below concern three of these types.

**Messages.** Each `user.message` has an `id`, which serves as the row key, and a `content` array. The renderer needs four cases, because a block can be text, an image, a document or a redacted block. The timestamp label reads "processed" since `processed_at` records when the agent finished processing the message. The value is optional and can be null, in which case the label is left blank.

**Interrupts.** A `user.interrupt` pauses the agent's execution and returns control to the user. Its reach depends on `session_thread_id`:

| `session_thread_id` | Session kind | What is interrupted |
|---|---|---|
| present | any | the named thread only |
| absent | multiagent | every thread that is not archived |
| absent | single-agent | the primary thread alone |

The row states this reach in words, so that a broad interrupt is not mistaken for a narrow one.

**Confirmations.** A `user.tool_confirmation` settles a pending tool execution, and its `result` is `"allow"` or `"deny"`. Denied rows get a space for `deny_message`, the optional text that explains the decision, which can have a length of up to 10000 and so needs a collapsible display. Allowed rows need no such space, as the field is valid only on a denial.